**A pairing session: learning the Claude Enterprise member and invite endpoints**

*Priya is showing Tomás, new to the IT team, how they use Anthropic's Admin API for their Claude Enterprise (claude.ai) organization.*

**Tomás:** What can this API do with people?

**Priya:** It lists members, finds them by email, changes roles and removes them. It sends and withdraws invites, manages groups and who is in them, and reads custom roles. A beta call also signs someone out everywhere. Start with this, using the Python SDK, which takes your key from `ANTHROPIC_API_KEY`:

```python
import anthropic

client = anthropic.Anthropic()

for member in client.organization.users.list(limit=20):
    print(member.id, member.email, member.role)
```

**Tomás:** Is my key safe to experiment with?

**Priya:** Yours is an Enterprise Admin API key with `read:org_audit`, a read-only scope. It can call any user management `GET`: members, invites, groups, group members and custom roles.

**Tomás:** Which member paths should I know?

**Priya:** `GET /v1/organizations/users` lists or looks up by email. On `/v1/organizations/users/{user_id}`, `GET` fetches, `POST` changes the role and `DELETE` removes. Members with `owner`, `membership_admin` or `primary_owner` can't be modified or removed through the API.

**Tomás:** And if someone stayed signed in on a borrowed computer?

**Priya:** `POST /v1/organizations/users/{user_id}/sign_out`. That's the beta one, and the person remains a member.

**Tomás:** What about someone who hasn't joined yet?

**Priya:** That's an invite. `POST /v1/organizations/invites` sends it. `GET` on that path, or on `/v1/organizations/invites/{invite_id}`, tracks its status. `DELETE /v1/organizations/invites/{invite_id}` withdraws it before acceptance.